**My prompts were tuned carefully on Claude Haiku 3.5. A newer Haiku should respond to them the same way, so can I skip touching them for Claude Haiku 5.5?**

Plan to review them. Claude 4 and later models, which include Claude Haiku 5.5, communicate in a more concise, direct style, and they need explicit direction. A prompt written for Claude Haiku 3.5 or Claude Haiku 3 was tuned against a model from before that shift. As part of migrating your Messages API code, read each prompt for places where it implies what you want and state it outright. Anthropic's guides "Prompting Claude Haiku 5.5" and "Prompting best practices" are the references to check your prompts against.